An export and import between two devices running Claude Desktop on third-party (3P) works only within one organization. When an import is refused on these grounds, the user turns to an administrator, who checks whether both devices belong to the same organization. The import error that signals this problem says **That export was made in another organization. Choose an export made in this organization.**